**Does demand-intake run a conflicts check on the counterparty?**

It does not. The `demand-intake` skill in the litigation-legal plugin (Anthropic's claude-for-legal GitHub repository) prepares context for a demand letter, and it states that the conflicts check itself lives in the matter-intake workflow or outside the skill.

What the skill provides is a flag. If the counterparty is a customer or a known entity, Claude is told to point out that the demand should clear conflicts before sending, per the plugin's configuration file:

```
~/.claude/plugins/config/claude-for-legal/litigation-legal/CLAUDE.md
```

A completed intake therefore does not mean that conflicts have been cleared. When the flag appears, the check still has to be done elsewhere before the letter goes out.